Before launch, the developer of a music-licensing marketplace has to choose which model will condense sync agreements for artists. A summary that misstates a territory or an end date would mislead the person signing, so the cheapest option makes her uneasy.

For legal document summarization on Claude Platform, Anthropic recommends starting with Claude Opus 5.6, whose model ID is `claude-opus-5-6`. The reason is accuracy: legal summaries must be correct. A smaller model such as Claude Haiku 5.5 becomes worth trying when the size of the documents, or how many there are, makes cost a concern.

Her marketplace can therefore ship with `model="claude-opus-5-6"` in its Claude API calls. If the catalog later grows until the bill matters, she can try Claude Haiku 5.5 on the same agreements.